**We're bumping a C# service from `claude-sonnet-5-5` to `claude-sonnet-5-6`. Do the allowed refusal fallback models change?**

Yes, one more becomes available. In the array form of server-side refusal fallbacks, where you name the model that takes over a declined request, Sonnet requests have a restricted choice:

| Request model | Models the array may name |
|---|---|
| `claude-sonnet-5-5` | `claude-sonnet-5` |
| `claude-sonnet-5-6` | `claude-sonnet-5-5`, `claude-sonnet-5` |

After the upgrade, the beta messages call in the Anthropic C# SDK could carry:

```csharp
Fallbacks = new([new("claude-sonnet-5-5")]),
Betas = ["server-side-fallback-2026-07-01"],
```

An existing `claude-sonnet-5` entry stays valid for both versions, and neither version may name `claude-opus-4-8`. The feature is a beta, documented only for the Claude API and Claude Models on Google Cloud (Anthropic managed).